**Q: If I filter Claude usage by RBAC group, I assume it uses who's in the group today. Someone switched groups mid-month, so does all their usage move?**

It does not use today's membership. The `rbac_group_ids[]` filter on the Claude API's beta `GET /v1/organizations/analytics/usage` endpoint matches a row when the user belonged to any of the listed groups on the UTC day the usage occurred. A person who switched groups matches each group for the days they belonged to it. Usage with no group attribution never matches this filter.

The filter accepts up to 100 entries, as tagged RBAC group IDs (`rbac_group_...`) or bare group UUIDs. It cannot be combined with grouping by a tag. The endpoint requires a `read:analytics` key or an Admin API key and is unavailable to organizations with HIPAA readiness enabled.